Running 751 eligible staff against a 3.0% merit pool and then drafting 738 compensation letters from a template is one of Anthropic's examples of Claude, on "Opus High," doing people-team work. In a second example, 612 engagement survey responses and 384 comments become a five-slide executive readout, and the People readout skill keeps its shape the same as the last wave's. A third compares a job description with leveling guide v4 and adds an interview kit. These are the HR sample tasks on the Claude product overview page.